Any single layer can fail: that is the assumption Anthropic says it starts from when protecting its AI agents. The reasoning is that an agent with real access brings three risks that must be planned for, namely overreach, hijacking and misuse, and relying only on human approval would leave some of them uncaught. Anthropic sets out this position in "How Anthropic secures its agents."